**When a clinic student runs `/legal-clinic:status`, how does it work out whether a supervisor needs to see the result?**

It goes by audience. The `status` skill, part of the legal-clinic plugin in Anthropic's claude-for-legal GitHub repository, writes a case status summary for one of three readers, chosen by the argument:

```
/legal-clinic:status client
/legal-clinic:status internal
/legal-clinic:status court
```

Each version is then routed for supervision according to who will read it. The routing follows the clinic's config file at `~/.claude/plugins/config/claude-for-legal/legal-clinic/CLAUDE.md`, which the skill loads first for the supervision style, plain-language standards and jurisdiction. A client update, a professor's briefing and a court report drawn from the same case notes can therefore be handled differently.